Halfway through a bedtime story, the connection in a children's reading app drops, and the child has already heard the first part. The app's old fix was to send the unfinished text back as the start of Claude's turn so that the story picked up mid-sentence.

That is a prefill, a partial assistant message, and Claude 4.6 and later models and Claude Mythos Preview reject it on the last assistant turn with a 400 error. On these models, the continuation moves into the user message and includes the final text of the interrupted response:

```text
Your previous response was interrupted and ended with `[previous_response]`. Continue from where you left off.
```

The app fills `[previous_response]` with the story's last words. When the continuation is part of error handling or incomplete-response handling and there is no UX penalty, such as a story generated before anyone listens, the app retries the Claude API request instead.